**I thought the whole point of /ship was that Claude Code merges the PR once everything is green. Mine is just sitting there. Did something break?**

Merging is your step, so an unmerged pull request is expected. After its review, `/ship` starts a watch, in which Claude keeps working on the pull request's checks and comments, and `/steward` starts the same kind of watch. Once checks pass and comments are answered, Claude can tell you so in the Claude Code session. You then merge the pull request yourself.

Whether it can be merged at that point depends on your permissions and on your repository's branch rules.